To get a cheap recap after an expensive investigation, Mei's pet-insurance quoting team has been copying the findings into a brand-new chat. Claude Platform's Python orchestration mode example shows how to stay in one session. The mode is a switch that makes parallel fan-out the default, and it can be turned off on the same `ModeAgent` object:

```python
agent = ModeAgent(MODEL)
print(agent.turn(task))
agent.set_mode(False)
print(agent.turn("Briefly summarize what you found above, no fan-out needed."))
```

The exit notice is delivered with the next user turn as a mid-conversation system message, a feature that requires a supporting model and platform. The earlier messages remain in the conversation, the top-level `system` field never changes, and the orchestration tool returns to per-request opt-in. A single run of the script thus demonstrates one turn with the mode on, then one with it off.